For a Claude Managed Agents agent to read and write the memories held in a memory store (`memory_store`, a named container scoped to a workspace, with beta API support), the store is mounted as a directory. The mount comes from attaching the store to the session in which the agent runs. The attachment is made through the session's `resources[]`.